Every new chat starts the same way for Mr. Okafor: he retypes that he teaches ninth-grade history, what his classes are like and what he is aiming for this term. When he skips that preamble, the answers come back generic.

The Claude Academy course "AI Fluency for pK–12 educators" addresses this habit. Learners build a reusable context document that captures their role, their students and their goals for future AI collaborations. In the first part, "Introduction and AI Fluency framework," they also articulate their values, goals and constraints so that every later AI interaction starts from the right context. Mr. Okafor would write that document during the course and reuse it in place of his retyped introduction. The course's examples use Claude.ai, though any AI tool will work.